A `results.jsonl` row describes one eval case in the claude-api skill's format, and it is also where the case's input artifacts are declared. They are listed in the row's `attachments` array:

```json
"attachments": [{"kind":"pdf","ref":"baseline/inputs/case_3.pdf","alt":"source doc"}]
```

In this entry, `kind` is `pdf` and `ref` is the file path relative to the flow root (`.claude/hillclimb/<flow>/`). The full viewer, `build-report.mjs`, renders input artifacts above the first user turn. The lite report does not render them.